A startup's head of finance must show lenders what the company owes, and several obligations are partly due soon and partly due later. The financial-statements skill in Anthropic's knowledge-work-plugins finance plugin handles this in its balance sheet reference format, where deferred revenue, long-term debt and operating lease liabilities each appear in both groups:

```
Current Liabilities
  Accounts payable
  Accrued liabilities
  Deferred revenue, current portion
  Current portion of long-term debt
  Operating lease liabilities, current portion
  Other current liabilities
Total Current Liabilities

Non-Current Liabilities
  Long-term debt
  Deferred revenue, non-current
  Operating lease liabilities, non-current
  Other non-current liabilities
Total Non-Current Liabilities
```

According to the skill, an item is current when it is expected to be settled within 12 months, or within the operating cycle if that is longer. He splits each obligation on that basis and has a qualified financial professional review the result, as the skill advises.